A graduate student tries to link his texts to Claude Code on his MacBook. A permission box appears, he dismisses it with Don't Allow out of habit, and the server quits at once with `authorization denied`.

The iMessage plugin for Claude Code reads `chat.db`, the Messages database, which macOS protects with its TCC permission system. The plugin therefore needs Full Disk Access for whichever app launched bun: Terminal.app, iTerm, Ghostty or an IDE. The first time the server reads the file, macOS asks whether that app can access Messages, and the right answer is **Allow**.

Since the student declined, he has to grant access by hand: **System Settings → Privacy & Security → Full Disk Access**, then add his terminal. The same manual step applies when the prompt never appears. Without the permission, the server exits immediately.